Verifying a legal summary is easier when each referenced legal point carries a citation, and Claude can be prompted to supply them. A developer who wants guidance on keeping information both accurate and explainable has a dedicated resource to explore. It is the Citations recipe, part of the Claude Cookbook, and its address is https://platform.claude.com/cookbook/misc-using-citations.